Mariana runs analytics operations at a meal-kit company and wants Claude to build Amplitude charts from her team's channel requests. Her plan is to log in with her own Amplitude account, which can open every project the company has.

That plan would hand her reach to the whole team. In Claude Tag, the **Sign in to Amplitude as Claude** route makes Claude act as whichever Amplitude user signed in, and anyone in a channel where the connector is on can ask Claude to use it. Everything that user can reach in Amplitude becomes available to every member of those channels.

Mariana should create a dedicated Amplitude user for this connector, such as `claude@yourcompany.example.com`, and complete the sign-in as that user, never with her personal account.